Storing a new connect token for a Claude Enterprise MCP tunnel on Docker Compose overwrites the previous one, which should already be in a secrets manager and remain there until revocation. With the new value in the shell variable `TOKEN`, the file is written with mode `0400`, owner `65532` and group `65532`:

```bash
printf %s "$TOKEN" |
  sudo install -m 0400 -o 65532 -g 65532 /dev/stdin data/connect-token
sudo ls -l data/connect-token
```

A nonzero size and a current timestamp confirm the write to `data/connect-token`, a path relative to the deployment directory.